Rosa runs a small accounting practice, and Claude has been answering questions in her firm's Slack channel. She wants to look at the settings for that channel and has spent ten minutes hunting through menus without finding the right screen.

The link is closer than she expects. In Claude Tag, which adds Claude to a team's Slack workspace as a member, each reply from Claude has a Configure option beneath it, and selecting Configure opens the channel's settings. Rosa can scroll to any thread in which Claude has answered and choose Configure under that reply. If she only wants to adjust one request, by adding context or changing direction, she can instead reply in the thread, where Claude reads every message without a new tag.